The upload layout for a custom Agent Skill is more flexible in the Claude Skills API when no `skills-2025-10-02` beta header is sent: `SKILL.md` may be placed at the root of the upload. With the beta header, the files must sit inside a top-level directory whose name matches the Skill's `name`. Either way, the stored paths come out the same.